**Q: We run our Zoom Contact Center app as a PWA. I've been assuming the `x-zoom-app-context` header always arrives with the request, so I can read the app context from it. Is that safe?**

A: No, not on the PWA (progressive web app) path. According to the Contact Center web troubleshooting guide in the Zoom plugin, a partner-built Claude plugin in Anthropic's knowledge-work-plugins repository, the PWA path does not provide the `x-zoom-app-context` header consistently. Code that depends on the header can therefore find it missing. When the app context header is missing in a PWA, the guide's fix is to use `getAppContext()` together with a backend token decryption flow. Both pieces belong to the fix: the call to `getAppContext()` and the decryption of the token on your backend.